How wide should the storage column be? The developer of a knitting-pattern marketplace plans to save a list of numbers for each pattern description, so that similar patterns can be found later, and needs to know what shape comes back.

Those lists are embeddings. Anthropic doesn't make an embedding model, and Voyage AI is one provider. With the `voyageai` Python package, two texts sent to `voyage-4` come back as `result.embeddings`, a list holding two vectors. Each vector contains 1024 floating-point numbers, and each is read by position:

```python
import voyageai

vo = voyageai.Client()
texts = ["Cabled wool cardigan", "Striped cotton baby blanket"]

result = vo.embed(texts, model="voyage-4", input_type="document")
print(result.embeddings[0])
print(result.embeddings[1])
```

For this call, the developer plans on 1024 floats per pattern. Beyond `model` and `input_type`, the `embed()` function takes a few other arguments, and the MongoDB documentation has more information on the package.